**The `platform_federation_issuer_*` activity types**

`platform_federation_issuer_created`, `platform_federation_issuer_updated` and `platform_federation_issuer_archived` are activity types in Anthropic's Compliance API feed (`GET /v1/compliance/activities`). They record the creation, update and archiving of an OIDC federation issuer. Creating an issuer registers an external identity provider, which federation rules can then trust for workload authentication. All three names are accepted by the `activity_types[]` query parameter.